A graduate student with a Claude Max plan wants Claude to sign in to her library and journal accounts during browser tasks. She has a password manager subscription with 1Password and wants a checklist before she starts installing things.

She is preparing for 1Password for Claude, a beta feature for paid Claude plans (Pro, Max, Ultra, Team, Enterprise) in which 1Password fills stored logins on the page for Claude. She needs six things:

- A Mac
- Claude Desktop
- Claude in Chrome
- A 1Password account on an individual, family, or business plan
- The 1Password desktop app
- The 1Password browser extension

Both 1Password pieces are required, the desktop app as well as the extension. People on a Claude Team or Enterprise plan have one more condition: an Owner must enable the integration for the organization, because it is off by default on those plans.